Fifteen minutes is how long an edit to an organization's Claude IP allowlist can take to affect traffic, with certain Claude Enterprise connections slower still. Removed ranges follow the same delay as added ones, so a system left off the list may keep working at first and be blocked later. A 403 response in an application is the sign to look for, and the remedy is adding the overlooked address. This timing applies to updates sent through the Admin API's IP allowlist endpoints (beta).